Following a firewall change, a network administrator at an engineering firm wants to know whether the pods that run Claude Code cloud sessions are getting errors when they poll. She has been searching logs one pod at a time.

Those pods are runners in a Claude Code self-hosted environment, available in public beta on Team and Enterprise plans. A runner executes sessions on your own hosts, and its poll call is named PollWork. The sample Prometheus alert `ClaudeRunnerPollErrors` detects failing PollWork calls per pod. It fires at warning severity when the 5-minute error rate stays above zero for 2 minutes, and its summary names the pod and the rate.

```yaml
- alert: ClaudeRunnerPollErrors
  expr: sum by (pod) (rate(claude_code_self_hosted_runner_poll_errors_total[5m])) > 0
  for: 2m
  labels: {severity: warning}
  annotations:
    summary: "Runner {{ $labels.pod }}: PollWork failing ({{ $value | humanize }}/s over 5m)"
```

The sample values can be tuned for her fleet.